A developer of a homework-help app is forecasting how files will build up in the Amazon S3 bucket that holds the workspace's safety data. His spreadsheet assumes that everything disappears on one schedule.

It needs two schedules. With customer-owned storage in Enterprise Frontier Safeguards (EFS), a Claude Platform beta, the setup file's lifecycle rules treat these files differently. Transcripts and Safety Case summaries expire after 28 days, and their earlier versions are deleted 3 days after that.

All other Safety Case files, including the responses that your team writes, expire after 2,555 days, or about 7 years. Each earlier version of those files stays for the same number of days, counted from when it stops being current. His forecast should treat that second group as long-lived.